**Claude Tag and related Slack threads**

Claude Tag, through which people mention Claude in Slack, was improved in the Claude Code 2.1.288 release of October 2, 2026. Claude began to also follow a related Slack thread in another channel that it had only read. As a result, updates posted in that thread reached the conversation that depended on them.